Several departments are each asking a technology chief for permission to set up their own AI tools, and he has to decide whether to allow it. Alter Domus, a private markets fund administrator, settled that question early, according to Anthropic's case study. Its technology organization, led by Chief Technology Officer Demetry Zilberg, chose not to let each team stand up its own AI tools. It decided to build one platform that every product sits on top of, with one set of guardrails, one place where every AI call is governed, and one library of what has been built. That platform is built on Claude and runs on Amazon Bedrock. The company's internal assistant, DomusAI, and its document processing engine were both built with Claude.